Before quoting a test score to his manager, Diego, a data analyst, wants to know exactly how the number was derived. He has been burned before by dashboards that averaged the wrong thing.

The arithmetic in the Claude Cookbook "Tool evaluation" notebook (Python, September 10, 2025) is short enough to check by eye. Inside `run_evaluation`, each task result carries a `score` (1 for an exact match with the expected answer, 0 otherwise), a `total_duration` and a `num_tool_calls`:

```python
correct = sum(r["score"] for r in results)
accuracy = (correct / len(results)) * 100
average_duration_s = sum(r["total_duration"] for r in results) / len(results)
average_tool_calls = sum(r["num_tool_calls"] for r in results) / len(results)
total_tool_calls = sum(r["num_tool_calls"] for r in results)
```

Accuracy is the summed score over the number of results, times 100. Duration and tool calls are plain per-task means, and the total is an unweighted sum of `num_tool_calls`.